`skill_id` and `version` are the two path parameters of Download Skill Version Content, a beta endpoint of the Claude API that returns a skill version as a zip archive. Both are strings. `skill_id` picks out the skill, and `version` picks out which version of that skill has its content downloaded. They fill the placeholders in `GET /v1/skills/{skill_id}/versions/{version}/content`.